One print shop has three projects on Claude Managed Agents. The first is a brand-new assistant for order questions. The second is a new press-scheduling agent that must freeze completely while the floor manager looks at a proof. The third is a year-old stock agent with a working client. The developer wonders which of them should keep working while tool calls run.

Async tools, enabled at creation with `async_tools={"type": "enabled"}`, provide that behavior, and they suit new sessions and deployments. The order assistant should get them, provided that its model and platform support them.

The press scheduler should not. With async tools, an approval holds only its own call and not the agent, so other work could continue while the manager decides.

The stock agent should also stay as it is. Its client already exists, and async tools change how a client must answer calls.